**I keep one Claude project for a novel and another for my garden plans. Will what Claude remembers from the novel leak into the garden chats?**

Not through project memory. Every Claude project keeps a memory of its own, and while you work in a project, Claude doesn't draw on memory from your other projects. In the garden project, the novel project's memory is left out.

Claude does combine two things there: the garden project's own memory and your memory from chats held outside of projects. If you don't want that second part in the mix, turn off "Use account memory" under **Memory** on the project's page, which keeps the project's memory fully separate.